**Should Claude supply the payee in a payment tool call?**

*Designing tool inputs for a Claude Messages API agent that uses async tools. The simplest option is letting Claude pass the payee and the address directly. Any reason not to?*

Yes: a value such as a payee, address or URL shouldn't be used straight from Claude's call. In an application with async tools, where slow calls get a `"running"` result first and the outcome later, take a risky step's values from your own records. There are two ways to do that. The tool can take an ID, and your code looks up the payee, address or URL. Alternatively, your code can check the value against a list that your application keeps. Tool output can still influence which listed value Claude picks and when.